**Worked example: inspecting and clicking a small icon with the browser toolset of Anthropic's beta Messages API**

Suppose a page shows an icon too small to identify. Three browser actions from the beta Messages API (`/v1/messages`) handle the case, and they all measure in viewport pixels.

The first step is `screenshot`, which captures the browser viewport as it currently is. Its sole input is an optional `tab_id`.

Next comes `zoom`, which returns a cropped screenshot of one viewport region, scaled up for a closer look at small icons, buttons or text. The `region` array must hold exactly four numbers in the order [x0, y0, x1, y1], in the same viewport-pixel space as a full screenshot. A `tab_id` is optional.

```json
{
  "type": "tool_use",
  "id": "call_4",
  "name": "zoom",
  "toolset_name": "browser",
  "input": { "region": [600, 40, 760, 120] }
}
```

The last step is the click. Both `left_click` and `right_click` take a `target` of type `BetaBrowserClickTarget`, meaning either an element reference (`BetaBrowserRefTarget`) or a coordinate (`BetaBrowserCoordinateTarget`). A coordinate has `type: "coordinate"`, an `x` measured from the left edge of the viewport and a `y` measured from the top edge, each with a minimum of 0. Its frame is that of a full-viewport screenshot, so the click below uses full-screenshot numbers.

```json
{
  "type": "tool_use",
  "id": "call_5",
  "name": "left_click",
  "toolset_name": "browser",
  "input": {
    "target": { "type": "coordinate", "x": 680, "y": 80 },
    "modifiers": "shift"
  }
}
```

The optional `modifiers` string holds a modifier key chord down for the duration of the click. Other example values are "ctrl+shift" and "cmd+alt". Both click actions also accept an optional `tab_id`.